**Q: Kepler holds both SOC 2 Type II and ISO 27001, correct?**

Not both, as of April 30, 2026. Anthropic's article of that date on how Kepler builds with Claude reported that Kepler had SOC 2 Type II certification, while its ISO 27001 certification was still underway. Kepler, founded in 2025, makes Kepler Finance, a research platform where financial analysts ask questions in plain English and receive verifiable answers. The article lists the two certifications alongside the rest of Kepler's compliance infrastructure (full audit logging, siloed customer environments and end-to-end provenance), which financial institutions require before they engage.